**Observability and header settings that can break an upgrade**

Three problems can follow an upgrade to self-hosted Claude Managed Agents 0.20.0 when headers and telemetry go unchecked: a server that fails to start, a server log that gets exported, and rejected model or MCP (Model Context Protocol) calls. Search your configuration ahead of the maintenance window to learn whether you're exposed. The check applies if you export traces, set `inference.headers`, or use `OTEL_LOGS_EXPORTER`.